**How many people can hold the top role**

The deputy director of a water utility wants backup at the highest level of admin control, so that vacations never leave the account without someone in charge. She drafts a list of five senior staff to receive the top role.

Claude for Government caps this. An organization may have up to three active Primary Owners, the role that can do everything an Owner can plus grant or remove the Primary Owner role and change a Primary Owner's seat tier. She should pick at most three from her list. The other two can be Owners, who can still open the organization admin portal and manage users, seats and settings, but cannot grant or remove the Primary Owner role.